# Memo to a Teammate Trimming a Java Application

Hi Dana,

You asked what to watch for while slimming down the desktop tool that calls the Claude API through the Anthropic Java SDK. Here are answers to your three ideas.

**Running R8 on the build.** Go ahead. The SDK does use reflection, but it remains usable with both ProGuard and R8, because `anthropic-java-core` is published with a configuration file of keep rules. Either tool should detect and use that file without help. Copying the rules in manually is the fallback if it turns out to be necessary.

**Dropping OkHttp in favor of our own transport.** This is supported. Change the dependency from `anthropic-java` to `anthropic-java-core`, which does not depend on OkHttp:

```kotlin
implementation("com.anthropic:anthropic-java-core:3.27.0")
```

Then write a class implementing the SDK's `HttpClient` interface and use it to construct `AnthropicClientImpl`. The asynchronous counterpart is `AnthropicClientAsyncImpl`. The keep rules travel with the core artifact, so this swap still brings them in.

**Forcing one old Jackson version across the project.** Be careful with this one. Jackson handles the SDK's JSON serialization and deserialization. The default dependency is 2.19.4, and the lowest compatible release is 2.13.4. If your Gradle override lands on something incompatible, the SDK detects it and throws an exception at runtime, so a successful build does not settle the question. There is a second risk: older Jackson versions carry bugs that can affect the SDK, not all of them are worked around, and the expected remedy is for us to upgrade Jackson.

Sam